**Q: Which scopes for Security posture data in the Compliance API? One key for both events and results?**

The two sources of Security posture data take different scopes on your Compliance Access Key:

| What you read | Scope |
| --- | --- |
| Activities in the Activity Feed (changes to attestations, people's recorded statements on controls) | `read:compliance_activities` or `read:org_audit` |
| The results endpoint (each control's current result) | `read:compliance_org_data` or `read:org_audit` |

`read:org_audit` is accepted in both places, so a key that holds it meets the scope requirement for each. A key with only `read:compliance_activities` can read the feed but lacks the scope for the results endpoint, and a key with only `read:compliance_org_data` is in the opposite position.